**Listing Claude files with a gcloud access token**

A developer with a Google Cloud project, a workspace ID and the `gcloud` command can obtain an access token in the shell and use it to list files. The project and workspace go into the URL as `$ANTHROPIC_GOOGLE_CLOUD_PROJECT` and `$ANTHROPIC_GOOGLE_CLOUD_WORKSPACE_ID`, and the token goes into the `Authorization` header. The result is the Claude API's List Files call in its form for Google Cloud (Anthropic managed):

```bash
curl https://claude.googleapis.com/v1/projects/$ANTHROPIC_GOOGLE_CLOUD_PROJECT/locations/global/workspaces/$ANTHROPIC_GOOGLE_CLOUD_WORKSPACE_ID/invoke/v1/files \
    -H 'anthropic-version: 2026-10-21' \
    -H "Authorization: Bearer $(gcloud auth application-default print-access-token)"
```